Halfway through a sprint ticket titled "connect our cloud account to Anthropic", a developer on a spreadsheet-assistant product learns from a teammate that the account, which runs the product's Claude calls, already has a data retention exemption.

That detail means the ticket should pause. The task is to create a linked cloud account, an AWS account, Google Cloud project, or Azure subscription that the organization proves it administers so that Anthropic programs can apply there. Three conditions call for contacting the Anthropic account team before linking: the account already has zero data retention (ZDR), the account has a data retention exemption, or the organization offers ZDR to its end customers. The linking setup opens with a step to check for reasons to wait. The developer writes to the account team first, which matters because only Anthropic can unlink an account afterward.